**Q: Devs are on Claude Enterprise now. If I kick them out of the Console org, all their Console API keys die, correct?**

Only some of their access ends. Removing a migrated developer from the Claude Console org revokes their Console login tokens and disables their Claude Code workspace key, which stops further Console billing from interactive use. API keys they created in other Console workspaces are not disabled by the removal, so review those and disable them separately. Rotating the developers' keys is an alternative to removing them.

Timing matters here. Do this only after you have validated the migration and confirmed that Enterprise access works for those people, because there is no automated rollback.